`setMessagesParams(['maxTokens' => $doubled])` retries a cut-off response in the PHP SDK's tool runner, the beta helper that loops over Claude API requests and tool calls. Called inside the loop, it discards the truncated message, and the next iteration tries again with the larger budget. Array keys are camelCase, the same as the named parameters of `toolRunner()`. The ceiling, 8192 here, is chosen by the developer.

```php
use Anthropic\Beta\Messages\BetaStopReason;

$maxTokenCeiling = 8192;

foreach ($runner as $message) {
    if ($message->stopReason === BetaStopReason::MAX_TOKENS->value) {
        $current = $runner->getParams()['maxTokens'];
        if ($current >= $maxTokenCeiling) {
            break;
        }
        $doubled = min($current * 2, $maxTokenCeiling);
        $runner->setMessagesParams(['maxTokens' => $doubled]);
    }
}
```